Computing a `PairedDelta`, the variant-versus-reference comparison in hillclimb state schema v2 (the claude-api skill's eval report format), involves three stages. First, only the cases present in both variants are kept. Second, each kept case yields one delta: the mean of the variant's reps (repeated runs of that case) minus the mean of the reference's reps. Third, a confidence interval is taken over the resulting per-case deltas. Reps are therefore averaged within a case before any subtraction happens, and the interval is built from one number per case.